**`order`, `limit` and `page` on Retrieve remote session messages**

These three query parameters control sorting and paging on the Compliance API endpoint `GET /v1/compliance/apps/sessions/remote/{claude_remote_session_id}/messages`. `order` defaults to `asc` (oldest first), and `desc` reverses it. `limit` sets the most messages per page: default 100, minimum 1, maximum 1000. `page` takes the `next_page` token from a previous response. That token is opaque and its format may change without notice, so pass it back unparsed. Keep requesting pages until `next_page` is null.

```http
GET /v1/compliance/apps/sessions/remote/{claude_remote_session_id}/messages?order=desc&limit=1000
```